A program manager at a software studio is asked which of the team's workstreams spends the most on Claude. So far she has been matching timestamps against calendars.

If the work is organized in projects, Claude Desktop 20.12914.0 or later on third-party (3P) answers this through the OpenTelemetry export to the studio's collector. The telemetry of a chat or task in a project carries the project's ID in the attribute `claude.project.id`. So does a Code session in a project's folder on the user's computer.

To see what each project costs, she sums the `claude_code.cost.usage` metric by `claude.project.id`. The ID itself says nothing about the project, and the readable name arrives as `claude.project.name` only in certain cases. For costs by a label of her own, such as a client, tags are the tool instead.